The Claude Code analytics dashboard at claude.ai/analytics/claude-code shows adoption for organizations on Claude for Teams and Enterprise plans. It displays daily active users, sessions, and contribution metrics, and the contribution data can be exported as CSV. Estimated spend per user and per model is found elsewhere, in the spend report in org analytics.